**When is `"drop_block"` legitimate, and when do I retire it?**

*Reviewing a pull request that sets `thinking.block_binding.prefix_mismatch_behavior` to `"drop_block"` on all our Claude Sonnet 5.6 requests to the Claude API. What's the intended use?*

The setting, sent with the beta header `anthropic-beta: thinking-binding-controls-2026-08-01`, makes the API drop invalid thinking blocks instead of returning the "bound to a different conversation" 400. It has two intended uses: keeping existing conversations going while they hold a change you're fixing, and planned drops, such as after you write your own summary of the history.

It shouldn't stay on to hide a change your code keeps making, so ask whether the pull request does that. Dropped thinking can cost more and can affect quality and latency. Once a conversation's invalid blocks are out of its history, you can stop sending the setting.